Priya runs an internal inventory service that her company exposes to AI assistants over HTTP. Only staff who own a given warehouse's records should be able to reach them, and her first idea was to add a password argument to every tool the server offers.

The Model Context Protocol (MCP) handles access at a lower layer than individual tools. It provides authorization at the transport level, which means an MCP client (the application that connects to the server) can send requests to a restricted MCP server on behalf of a resource owner, the party whose data is being accessed. Version 2026-07-28 of the MCP authorization specification defines this flow for HTTP-based transports, so it covers Priya's server. Authorization is optional in MCP overall, but an HTTP-based implementation that supports it SHOULD conform to the specification.